Roughly every five states, or whenever the loop is stopping, is when Claude pushes during the state Medicaid policy crawl; it should not push after each state. Commits are more frequent: each state's `<state>.json` and the updated `STATES.md` are committed under the message `state-policy: add <ST> scraper config`. Both rules come from `state-policy/CRAWL.md`, the loop instructions in the fraud-detection skill of Anthropic's healthcare plugin.